**Hillclimbing a prompt for a Claude API app: 25 cases × 2 reps, train slice = lowest baseline scorers, hoping for a 5-point gain. Problems?**

Two, and both rank as defects that make the numbers actively misleading. First, the train/test split was selected by score. Low scorers "improve" on re-run by chance alone, and fixes target the tail. Re-drawing the split at random, stratified by `tags[0]`, is a small change that resolves this. Second, your noise floor exceeds the effect you seek. For a pass-rate, the half-width of the paired-difference 95% CI is roughly `1/sqrt(n·R)`, about ±14 points at 25 × 2, far above 5. More reps are the cheapest lever, followed by more cases.